In a `catch` block around `client.messages.create`, `Anthropic.APIError` takes the final position. The Claude TypeScript SDK's error classes are tested from most specific to least specific, and `Anthropic.APIError` is the least specific because the other classes extend it. Placed last, it handles any API error that the narrower branches did not match.

```typescript
try {
  await client.messages.create({
    model: "claude-opus-5-6",
    max_tokens: 16000,
    messages: [{ role: "user", content: "Suggest a name for a bakery." }],
  });
} catch (error) {
  if (error instanceof Anthropic.BadRequestError) {
    console.error("Bad request:", error.message);
  } else if (error instanceof Anthropic.AuthenticationError) {
    console.error("Invalid API key");
  } else if (error instanceof Anthropic.RateLimitError) {
    console.error("Rate limited - retry later");
  } else if (error instanceof Anthropic.APIError) {
    console.error(error.status, error.message);
  }
}
```